**Reaching the project's own files from a Claude Code plugin**

Sometimes a plugin component has to run a script or read a config file that lives in the project and isn't bundled with the plugin. Such a path starts from the project root, and the variable that Claude Code resolves to that root is `${CLAUDE_PROJECT_DIR}`. Files shipped inside the plugin are addressed with a different variable, `${CLAUDE_PLUGIN_ROOT}`.